**Cutting spend on a Yoruba and Spanish workload**

*Finance wants our Claude bill down and users want faster replies. We handle Spanish and Yoruba. Can I switch tiers without thinking about language?*

Language belongs in the decision. Picking a Claude model tier for multilingual work means weighing multilingual quality, cost and latency together, so compare the tiers on all three.

Within a single model, languages can differ a lot. On Global-MMLU (zero-shot, adaptive thinking at `max` effort), Claude Haiku 5.5 reaches 98.1% of its own English score in Spanish and 87.0% in Yoruba. Those percentages are relative to each model's English result, which makes them suitable for comparing languages within a model and unsuitable for ranking models. To choose between tiers, evaluate each candidate on your Spanish and Yoruba traffic.